After an agent's history is cleared, only what the summary captured remains, so a critical detail left out of it is gone from the context. To guard against that loss, a developer can write summarization instructions that name the information to carry forward, such as ticket IDs and progress status. These are custom summary prompts, recommended by the November 24, 2025 Claude Cookbook tutorial for SDK-based context compaction with `compaction_control` in the Claude Agent Python SDK. Server-side compaction is the suggested alternative when the model is Opus 4.6.